# Help desk triage card: local Microsoft 365 connector sign-in failures

Use this card when a user of Claude Desktop on 3P can't sign in to the local Microsoft 365 connector, the built-in server that calls Microsoft Graph from the device.

## Collect the logs

| Platform | Logs directory |
| - | - |
| macOS | `~/Library/Logs/Claude-3p/` |
| Windows | `%LOCALAPPDATA%\Claude-3p\logs\` |
| Linux | `~/.config/Claude-3p/logs/` |

Ask for `mcp-server-office365-builtin.log`, which records sign-in and Microsoft Graph errors. Ask for `main.log` from the same directory when the issue concerns configuration parsing or the connection lifecycle.

## Route by message

**To whoever runs the proxy:** "Couldn’t reach login.microsoftonline.com through your organization’s proxy". The `egressProxyPacUrl` script names a proxy for that host, and the proxy is unreachable, blocks the host, requires a sign-in, or presents a certificate that the connector doesn't trust. Either correct the problem at the proxy or have the script bypass it.

**To the owner of the local-mode app, the Entra app registered for this connector:** `AADSTS50011`. Read the redirect URI in the error text. It is `http://localhost` for a browser sign-in and the platform's broker redirect URI for a sign-in through the OS identity broker. On the registration, that URI is missing, differs in value, or sits under *Web*. It belongs under *Mobile and desktop applications*, so add or correct it there.

**To an Entra administrator who can grant consent:** `AADSTS65001`. The message reads admin consent required, and it means that the app's Microsoft Graph delegated permissions never received admin consent.